**Could not, would not, or never got the chance**

A zero in an eval may mean the model lacked the capability, refused for safety reasons, or was cut off by the harness, and a plain average treats all three alike. Hill-climbing a Claude-powered app calls for keeping them apart, with zeros from refusals reported on their own and not merged into zeros from capability misses. The tool for this is a failure class recorded on every attempt: refusal, harness-or-serving error, timeout or genuine failure.